Re-grading everything is the first step after a grader rubric is edited partway through an eval hill-climb on a Claude-powered app. Every variant is graded again from its stored outputs. The shift is then quantified by comparing old and new grades before overwriting, noting how many cases moved and whether the ranking of variants changed. Last, the person or agent running the loop decides with the app's owner whether the rounds completed so far still stand.